**Q: My team lead asked me to "put a cap on Claude." Which knob does she mean? I've found more than one.**

Ask what she wants to limit, because the Claude Platform has two controls with different jobs. If the concern is how long a single response can run, that is `max_tokens`. If the concern is how much one Claude Managed Agents session can spend, that is a session budget, a dollar cap on the session whose amount is written in cents ("500" is $5). The two are separate, so set each one where it applies. Behind both, configure a workspace spend limit, which acts as the final backstop.